**What Kubernetes permissions does the orchestrator for Claude Code self-hosted runners need, and can the Agent Proxy's Secrets share the runners' namespace?**

In the runners' namespace, the orchestrator's account needs `create` on `secrets`, plus `create` and `get` on `jobs`. Place the RoleBinding in the runners' namespace and have it name the account from the orchestrator's own namespace.

The Secrets of the self-hosted Agent Proxy (public beta) can't share that space; keep them outside the runners' namespace.

Be aware of what Job creation allows: an account with that right can start any pod in the namespace. That's why you should also enforce the `restricted` Pod Security Standard there, once the runner's pod template has its non-root settings.